**Choosing the breakpoint yourself, delegating it, or both**

A developer caching prompts on the Claude API can decide exactly where a cached prefix ends by tagging a block:

```json
{"type": "text", "text": "<examples>", "cache_control": {"type": "ephemeral"}}
```

Alternatively, the same field can appear once on the request itself, and the API positions the breakpoint. The approaches are not exclusive. Mixing them fails with a 400 in just two documented situations: 4 tagged blocks have used every slot, or the final block's TTL conflicts with the request-level TTL. The first approach is called explicit breakpoints and the second automatic caching.